Staff at an insurance brokerage sit through required AI sessions and then go back to working as before. The operations manager wants people to care about the tools, and another memo from leadership seems unlikely to help.

Hackathons are what Anthropic's Enterprise AI Transformation Guide recommends here, as a form of experiential learning. Step 3, "Scale impact," says they inject energy and experimentation into what could otherwise feel like mandatory corporate training.

The format described is teams competing to solve real business problems using AI. When they do, the guide says, learning happens organically, and the event builds enthusiasm that "top-down mandates can never achieve." To apply this, the manager would gather actual problems from the brokerage's work, form teams, and have them compete to solve those problems with AI.